During a trade conference, two panels run on Zoom at the same hour, and the organizer's technician must collect live transcripts from both in one program. The RTMS SDK quickstart in the partner-built Zoom plugin (anthropics/knowledge-work-plugins) describes a class-based approach for applications that need multiple concurrent connections. RTMS is how an app receives meeting media, through the `@zoom/rtms` SDK.

The technician calls `rtms.Client.initialize()` a single time, then creates one client per meeting:

```javascript
import rtms from "@zoom/rtms";

rtms.Client.initialize();

const client1 = new rtms.Client();
const client2 = new rtms.Client();

client1.onTranscriptData((data, ts, meta) => {
  console.log(`[Meeting 1] ${meta.userName}: ${data.toString('utf8')}`);
});

client2.onTranscriptData((data, ts, meta) => {
  console.log(`[Meeting 2] ${meta.userName}: ${data.toString('utf8')}`);
});

client1.join(meeting1Payload);
client2.join(meeting2Payload);
```

Each instance has its own callbacks, so lines from the two panels stay labelled apart, and each joins a different meeting with its own payload.